**Do old transcripts clean themselves up?**

*Hey all, we've run a pile of test sessions while debugging our webhook handler. I figured the conversation history expires on its own after a while. How long do I wait?*

Waiting won't remove it. In Claude Managed Agents (beta), a session is a stateful resource, and its transcript persists until you, the developer, delete it. Deletion is the step that ends retention, so the transcripts from your debugging runs are still there unless someone on your team has removed them. If you want them gone, add cleanup to your test routine. Relatedly, Managed Agents is not eligible for zero data retention (ZDR), except for self-hosted Managed Agents under Legacy ZDR.